**Does a long project notes file cost money on every message?**

An engineering manager whose team runs Claude Code on an API key notices that the project's instruction file for Claude has grown long. She multiplies its length by the number of messages per day and fears a large bill.

Her estimate is too high on dollars, but the file's size still matters. Claude Code prepends `CLAUDE.md` to every turn. Because of prompt caching, turns after the first are billed at the cache-read rate, which is much cheaper, so the dollar cost is lower than the raw line count suggests. Caching does not shrink the file, though. `CLAUDE.md` takes up room in the context window, the maximum text the model can consider at once, on each message. She should have the team keep it lean, under roughly 200 lines, and she can run `/cost` to see a session's spend.